**`mcpAppWidgetsEnabled` in Claude Desktop on 3P**

`mcpAppWidgetsEnabled` is a key that, set to `true`, lets Claude answer with ready-made cards in Claude Desktop on third-party (3P), in addition to the charts and diagrams it can draw. A card can be a comparison, a quiz, an itinerary, or a list of products, for example. The key requires Claude Desktop 20.10192.0 or later, and the cards are off by default. If the organization's collector records Claude's responses, the records leave the cards out.